**Server-side fallback, client-side fallback, and custom retries**

Server-side fallback, client-side fallback, and a developer's own retry code are the three ways to send a refused Claude API request to another model. A refusal is a 200 response whose `stop_reason` is `refusal`. When the declined request was benign, a retry on a different model through any of these routes is the recommended fix. Models covered by refusal and fallback handling include `claude-fable-5-2`, `claude-mythos-5-2`, `claude-opus-5-6`, `claude-sonnet-5-6`, and `claude-haiku-5-5`.